Creating, renaming, deleting and listing folders in a motion design account are each named by a tool available to Claude: `create_folder`, `rename_folder`, `delete_folder` and `list_folders`. Two more tools, `create_file` and `list_files`, are named for files, and `list_workspaces` is named for workspaces. This group belongs to the Jitter connector, the Claude marketplace integration that brings Claude into a user's Jitter files.